**Q: I keep my books on a cash basis, and I've never mentioned that to Claude. The month-end-prep skill will pull my QuickBooks P&L on cash basis anyway, right?**

No. The month-end-prep skill in Anthropic's small-business plugin (anthropics/knowledge-work-plugins) tells Claude to use the **Accrual** accounting method for the QuickBooks Profit and Loss report unless the user has said that they run cash-basis. If your books are on a cash basis, you need to say so.

The other settings for that report are the same either way. Claude is told to pull it through the QuickBooks connector, with a date range from the first day to the last day of the target month, and to include all accounts.